Three people have now proofread the model name in a seed-catalog copywriter, letter by letter, and it is spelled correctly. The Claude API still returns "not found."

Spelling is only one of four causes of an HTTP 404 `not_found_error`. The remaining three deserve a check in turn:

- **A retired model ID.** A name that was once valid may belong to a model that has since been retired.
- **A model unavailable to the organization.** The ID exists, but this organization cannot use it. The response is identical to the one for a nonexistent model, with a message starting `model: <id>`.
- **An invalid API endpoint.** The model may be fine while the request goes to a path that the API does not have.

Calling `GET /v1/models` lists the models the organization can use. If the ID appears there, the request's URL is the next thing to inspect.